The Claude Team plan is a paid plan for the Claude chat experience, built for teams. It gives each member a seat, with a larger per-session usage allowance than the Pro plan, and it adds tools for managing access and billing in one place. Availability is limited by geography: the Team plan is currently offered only in certain supported locations, so an organization needs to be in one of them to subscribe.